A developer at an energy monitoring company verifies records of Anthropic staff views and labels every field "proven" once a record checks out. His tool also crashes on some records that lack a workspace UUID.

Both problems involve `workspace_uuid` on `anthropic_access` activities, the Access Transparency events in the Compliance API Activity Feed. The field gives, in UUID format, the workspace the content belongs to. It's present when the access was scoped to a workspace and absent otherwise, so the tool must tolerate a missing key.

The labeling also overstates what was verified. The transparency log (beta) is an append-only, signed record of events that can be verified independently of Anthropic's serving systems. An event's entry there is a leaf. `workspace_uuid` is not one of the leaf fields, so an inclusion proof, which shows an event is in the log, doesn't cover it. The tool shouldn't mark that value as proven.